**Letting Claude judge success without asking you**

To spare yourself questions about whether a task has succeeded, give Claude a goal it can measure. "The endpoint returns 200 with the new field" is such a goal for backend work. "The screenshot matches the attached mock" serves for an interface, and "All tests in test_status.py pass" serves where tests exist. Each one can be checked by the session directly. Claude Academy's AI-native SDLC playbook describes this step as stating a target and making it quantifiable.